**Normalized coordinates as a request to Claude**

Normalized coordinates express a position on a fixed scale that ignores the image's pixel size. Claude does not work well when a prompt asks for them, as in "Return bounding box coordinates between `0` and `1000`." It works best with absolute pixel coordinates, and the prompt should request those explicitly. If the application needs a normalized range, it computes one itself from the pixel values, using the dimensions of the image as Claude resized it.